Record, run, check, reply: those steps follow each Claude API response in a computer use session written with the Python SDK. Recording comes first, so Claude's turn enters the history before any action executes. The requested actions then run in order. If nothing was answered, the history is returned, and if there are results, one user message carries them all.

```python
messages.append({"role": "assistant", "content": response.content})  # record
tool_results = process_tool_calls(response)                          # run
if not tool_results:                                                 # check
    return messages
messages.append({"role": "user", "content": tool_results})           # reply
```

These lines form the body of `sampling_loop`, Anthropic's sample loop for `computer_toolset_20260801`.